Is the delay in rereading or in resending? For a Claude API application the answer picks the lever. If every call reads the same long prompt over again, use prompt caching. If every call also sends up a conversation that is long and keeps getting longer, keep caching and add message threads to it. Threads are a doubtful fit where a task ends after a single call, where the application's code alters earlier turns, or where context editing or compaction is required.